Client eligibility for an `environment_variable` vault credential in Claude Managed Agents (beta) comes down to how the client uses its secret. It must send the value verbatim in an outbound request, and in a place (header or body) that the credential's `injection_location` enables. The real value is swapped in at egress and never inside the sandbox, so any code that handles the variable locally works with an opaque placeholder. A client that validates the credential's format at startup might therefore reject it. This credential type is not yet supported with self-hosted sandboxes.